The `@` mention in the Claude Code VS Code extension adds a file or folder to your prompt. Type `@` and part of the name in the prompt box, then select one of the matches. For example, `@auth` matches both `auth.js` and `AuthService.ts`. A second method uses VS Code's Explorer: right-click the file or folder and select **Claude Code: Add to Chat**.